**How new must the model be for "running" tool results?**

*First time trying this. I want to answer a slow tool call right away and send the real output afterwards. Does it work on whichever Claude model I already use?*

It depends on the model. The feature is called async tools, and on the Messages API it needs Claude Opus 4.8 (`claude-opus-4-8`) or a newer model. No beta header of its own is required.

On an older model, the request returns a 400 error if it contains any of these three things:

- the wait tool (`wait_20261101`), which Claude calls when it has nothing to do until a result arrives
- a running result, which is a `tool_result` with `status: "running"`
- a late result, which is any result for a call after its first one